**Word documents and working files in `k12-lesson-plan-creation`**

The GitHub repository anthropics/k12-teacher-skills contains a skill called `k12-lesson-plan-creation`, which builds classroom-ready, standards-aligned lesson plans. One of its delivery routes is the Word path, specified in `rendering/docx.md`. On that path every document reaches the teacher as an editable Word file, and no artifact or Claude Doc is made.

The files come from a render script, `scripts/render_all.sh`, which reads the lesson's data file, `lesson.json`. For each entry in that file's `documents[]` array, the script writes one editable `.docx` and names it after the entry's `id`. Example names are `lesson_plan.docx`, `student_materials.docx`, `observation_template.docx` and `source_packet.docx`. The same run also produces `.html` and `lesson.json` working files.

The output directory, `$OUTPUT_DIR`, therefore holds two kinds of file, and the skill treats them differently. The Word documents are what the teacher sees. The `.html` files stay out of the conversation: Claude is told never to link them or name them, and the only format word allowed in its prose is "Word document".

Keeping the working files out of the conversation does not mean deleting them. The skill directs Claude to render straight into `$OUTPUT_DIR` and to leave everything the script writes where it is. The stated reason is that later revision turns re-render from the working files, even though the teacher only sees the Word documents.